**Reviewing a pull request that sets `azure.scope` to an internal storage API's registration "because we already have it." This is for self-hosted Claude Managed Agents calling our model gateway. Approve?**

Reject it. With `supplier: azure`, the server sends the gateway a Microsoft Entra ID token, and the gateway checks it against its own app registration. The scope must name only that registration. A token for another resource would let whoever runs the gateway act as the server at that resource.

The `credentials` block should be replaced with this shape:

```yaml
inference:
  credentials:
    supplier: azure
    azure: { scope: "api://11111111-2222-3333-4444-555555555555/.default" }
```

Build the value from the gateway registration's application ID URI or its application ID, followed by `/.default`. The digits above are a placeholder for your gateway's own value.